After pushing a small fix, Amara noticed that her dashboard still showed three nits for her pull request, although Claude's latest review had posted only one new comment. She suspected a bug in her script.

The script is likely fine. In Code Review, the managed service that reviews GitHub pull requests, the severity counts on the `Claude Code Review` check run include findings from earlier reviews of the pull request whose threads are still open. Amara's older, unresolved nits are part of the total.

The exception is a check run that kept an earlier result instead of starting a new review. Under the title `Code review skipped — no new changes`, the counts leave out nits and pre-existing findings from earlier reviews that are still open. That title also means no Important finding, a bug to fix before merging, remains open from the earlier review.